While browsing the working files of an automated proof attempt, a topologist finds a promising lemma in notes that stop midway. She wonders whether she can cite it.

She cannot treat it as a result. In the `siege` skill of the math-proof Claude Code plugin, a query marked "partial" in `DIR/index.md` (DIR is the run directory) has a `DIR/…_q{k}.partial.md` file. That file holds the unfinished and unverified notes of an engine, the worker answering the query, that was cut off. The DRAFT BRIEF tells the judge sub-agent that such notes are leads only and that nothing in them is established, and the REFINE BRIEF calls them "leads, not results." A finished answer file closes with an "=== END OF ANSWER … ===" line, and both briefs say that this line is bookkeeping, not mathematics.